**Is it true that a Harvey executive said the biggest gain from Claude Duet wasn't saving time?**

Yes. Curtis Salinas, Head of Business Technology at Harvey, described Anthropic's Claude Duet, a proactive agent for work, as "the closest thing I've had to a chief of staff who never clocks out." He said it reads everything, flags what needs him, and does the prep before he asks. In his words, "The time savings are nice, but the real change is coverage." He explained that he could follow far more of the business than one person could and still know what was moving.